**Finding out where tokens are going in a Claude Code session**

To learn which items are taking up room in the context, run `/context`. To see how many tokens have been used so far, run `/usage`. If you would rather keep that figure in view the whole time, configure the Claude Code status line so that it displays token usage continuously. These checks are useful because token costs in Claude Code scale with the size of the context.